Priya, a freelance developer, has been asked by a client to "put Zoom meetings inside our Mac app," and she wants a few reference shapes to compare before she quotes the job. The Zoom plugin, a partner-built Claude plugin in the GitHub repository anthropics/knowledge-work-plugins, has a file for this in its Meeting SDK skill. The plugin is meant for planning, building and debugging Zoom integrations, and the file sits at `partner-built/zoom-plugin/skills/meeting-sdk/macos/scenarios/high-level-scenarios.md`.

Titled "macOS High-Level Scenarios," it lays out three example app types. The first is an enterprise desktop collaboration app, the second a media-rich custom meeting app, and the third a training operations console. Each one gets three short points on how it is built, so Priya can match her client's request to the closest of the three.